# Code review: a Claude Code mod counter that saves a stale value

This JavaScript comes from a Claude Code mod, a plugin that draws a pane with an **Add one** button. `$.store` holds values the mod saves across sessions, and `count` is an atom, a named value in the reactive `$.state`.

```javascript
let startCount = 0

on('session.start', async ($, e, next) => {
  startCount = Number((await $.store.get('count')) ?? 0)
  return next(e)
})

// In the Button
onPress: async () => {
  startCount = startCount + 1
  await $.store.set('count', startCount)
  await update($, count, () => startCount)
}
```

**Problem.** The button builds its new value from a copy taken at `session.start`. Reading with `get` and later writing with `set` is not one atomic operation, so two local sessions that both read, change, and write `count` are in a race, and the later write replaces the earlier one. Here the gap between read and write stretches from session start to the press, so presses saved by another session in that time are overwritten.

**Requested change.** Move the `get` into the callback, save the result, and then write `$.state` so the drawing refreshes. `update` is imported from `claude-code`.

```javascript
onPress: async () => {
  // Read what the store holds now, which another session may have changed
  const saved = Number((await $.store.get('count')) ?? 0)
  // Save the new count, then show it
  await $.store.set('count', saved + 1)
  await update($, count, () => saved + 1)
}
```

**Remaining risk.** The revised handler is still not atomic. A write from another session that lands between this `get` and this `set` is lost.